Not every Claude API integration gets its tool schemas generated automatically. A developer who takes the manual approach to tool use writes them personally, and so does anyone whose SDK lacks support for the Tool Runner (beta). PHP belongs in this group too: `BetaRunnableTool` takes a run closure and wraps it around a schema authored by hand. All three situations use the raw JSON tool definition, in which the developer supplies the tool's `name`, its `description` and an `input_schema` for its inputs.